**First-time contributor here. What steps should I follow to add a new section to a Skills Cookbook notebook?**

The Skills Cookbook's guide, `skills/CLAUDE.md` in anthropics/claude-cookbooks, lays out five steps. Start by following the existing structure of `01_skills_introduction.ipynb`, the first notebook. Include a setup cell that has the imports and the beta headers; for Skills, the guide lists `code-execution-2025-08-25`, `files-api-2025-04-14` and `skills-2025-10-02` as the required ones.

Next, show the API call, the handling of the response, and the file download. Add examples of error handling after that. Finish by updating the checklist in `docs/skills_cookbook_plan.md`.